**My plan is to drop in the Zoom Phone Smart Embed iframe and fire off the config message right away. Is that the sequence?**

Not quite, because there is a wait in between. The phone skill of the Zoom plugin, a partner-built Claude plugin in Anthropic's knowledge-work-plugins repository, gives the Initialize UI stage of a Zoom Phone integration three steps. First the app loads the Smart Embed iframe or script. Next it waits for `onZoomPhoneIframeApiReady`. After that it sends `zp-init-config` and registers its event handlers. Sending `zp-init-config` immediately on load skips the second step, so hold the message until `onZoomPhoneIframeApiReady` has come.